Each customer of a bookkeeping service has its own ledger, and the backend developer's shortcut is simple: read the tenant ID from the request header and open that ledger. A caller who types a different ID would reach someone else's books.

His Model Context Protocol (MCP) server uses the Streamable HTTP transport, where SEP-2243 (created 2026-02-04, Final) mirrors tool parameters into headers. That proposal says header values implying access to specific resources, tenant IDs and region names for example, MUST be independently verified against the authenticated user's permissions before access is granted. He should look up what the signed-in user may reach and compare it with the header. A second rule covers privileges: header values MUST NOT be the sole basis for granting elevated privileges without server-side enforcement of rate limits and quotas. SEP-2243 records the design as accepted, and the current MCP specification governs later changes.